The Docker and headless setup in the Zoom plugin's PulseAudio guide (anthropics/knowledge-work-plugins repository) prepares such environments for the Zoom Video SDK for Linux in three stages. It installs PulseAudio, loads two modules that create virtual devices named `virtual_speaker` and `virtual_mic`, and writes the Zoom configuration file:

```bash
apt-get update && apt-get install -y pulseaudio

pactl load-module module-null-sink sink_name=virtual_speaker
pactl load-module module-null-source source_name=virtual_mic

mkdir -p ~/.config
echo "[General]" > ~/.config/zoomus.conf
echo "system.audio.type=default" >> ~/.config/zoomus.conf
```

The guide adds that using the SDK's own virtual audio speaker and mic is the better approach.